A school office manager wants to change how incoming calls are treated on one desk's line without touching anyone else's. The district's developer, Lena, looks for where that is set.

In the Zoom Phone API, call handling is configured per extension, so every path carries an `extensionId`. The Phone reference in the partner-built Zoom plugin, part of Anthropic's knowledge-work-plugins repository, lists four operations with their operation IDs:

```
GET    /phone/extension/{extensionId}/call_handling/settings                 getCallHandling
POST   /phone/extension/{extensionId}/call_handling/settings/{settingType}   addCallHandling
PATCH  /phone/extension/{extensionId}/call_handling/settings/{settingType}   updateCallHandling
DELETE /phone/extension/{extensionId}/call_handling/settings/{settingType}   deleteCallHandling
```

Lena reads the extension's settings with the GET, which takes no setting type. Any change needs `{settingType}` at the end of the path: POST adds a setting, PATCH updates it and DELETE removes it. All four paths sit under `https://api.zoom.us/v2`.